Does retained data age out on its own in a customer-held Enterprise Frontier Safeguards (EFS) bucket on Amazon S3? Not through the lifecycle rules. They put no expiry on current objects in `slab/`, `media/`, `safeguards-data/slab/` or `safeguards-data/media/`, and remove only noncurrent versions there, after 3 days. Inventory reports do have a lifetime: 14 days under `inventory/` and `safeguards-data/inventory/`, with 3 days for noncurrent versions. In the Terraform setup, the retained-data rules have ids ending in `-noncurrent-expiry`, such as `anthropic-safeguards-slab-noncurrent-expiry`, and the report rules have ids ending in `-inventory-report-expiry`.